Marta maintains a bakery chain's ordering site and has tried a dozen Claude Code plugins over the past months. Some of them pulled in other plugins automatically as dependencies, and she suspects several of those helpers now serve nothing. She hesitates to clean up because she doesn't want to lose the plugins she picked herself.

The shell command for this job is `claude plugin prune`. It removes auto-installed dependencies that no installed plugin needs anymore, and it never removes a plugin you installed yourself, so Marta's own choices stay in place. She runs it from her shell, outside a Claude Code session:

```bash
claude plugin prune
```

`autoremove` is an alias, so `claude plugin autoremove` does the same thing. The general form is `claude plugin prune [options]`.